Every question in a board-game rules app resends the same thick rulebook, which is served from the prompt cache after the first call. The developer is estimating next month's spend on Claude Fable 5.1 and has copied a cache discount from a spreadsheet made for a different model.

That copied figure is unsafe, because the price of a cache read differs by model. At their launch on September 1, 2026, Claude Fable 5.1 and Claude Mythos 5.1 priced prompt cache reads at $0.25 USD per million tokens. This is 0.025x their base input price of $10 USD per million tokens. At that rate, 40 million rulebook tokens read from the cache cost $10 USD.

Only reads became cheaper. Cache write prices were unchanged at that launch, so the estimate for storing the rulebook in the cache stays as it was.